Send the same add-to-group request twice for one Claude Enterprise user and the two responses differ. The second attempt fails with 400, because the Admin API refuses to add someone who already belongs to the group. Code that might repeat the request should expect that error or check the group's member list beforehand. The first attempt, made through `POST /v1/organizations/rbac_groups/{rbac_group_id}/members` with a `write:rbac_groups` key, returns the new membership's `rbac_group_id`, `user_id`, `email` and `created_at` in an object whose `type` is `rbac_group_member`.